**What comes back after a tool result is sent to Claude**

When a developer using the Claude API sends a request with the full message history, the tool schema and the tool result block holding a function's output, Claude has the information it asked for. It works that information into its reply to the user's original question. The reply takes the form of a regular text message, which is the final answer and the last step of the tool use workflow.